# Briefing for organization admins: Claude Code 2.1.352

Five items in the Claude Code 2.1.352 changelog concern people who manage Claude for an organization.

**Plugins.** A new managed setting, `pluginRedirects`, moves users from a plugin to a vetted copy in a marketplace that the organization manages. The move keeps the plugin's enabled state and its non-secret options.

**Models behind a Claude apps gateway.** The gateway's defaults were updated. An organization that wants to remain on an older Opus sets `ANTHROPIC_DEFAULT_OPUS_MODEL`, and one that wants an older Sonnet sets `ANTHROPIC_DEFAULT_SONNET_MODEL`. The `/model` command behind the gateway now shows the Opus, Sonnet and Haiku versions that the gateway offers.

**Scheduled tasks on the web.** Claude Code on the web handles a scheduled task differently when the organization has turned off that task's model. A Sonnet task, for example, now usually runs on the newest allowed Sonnet, where it used to switch to Opus.

**Claude Desktop on third-party providers.** In Claude Desktop's Claude tab, the auto-compact window for Sonnet 5.5 and Haiku 5.5 on third-party providers is now 500K, down from 1M. Admins can choose another size with `autoCompactWindow`.

**Claude Tag.** Allowed domains in access bundles now accept path patterns, so an admin can permit only some paths on a domain. Slack users also gained effort control: mentioning Claude with `!effort` and a level, such as `!effort xhigh`, sets how hard it works in that thread.